**When login lives on one host and the tools on another**

A platform engineer at a retailer runs the MCP server at `mcp.shop.example` while all company sign-in happens at `login.shop.example`. Connecting the server to Claude fails, although each host looks healthy from her laptop.

Claude MCP connectors with a separate authorization server host need a cross-host hint. She should confirm three things:

* The protected resource metadata, served at `/.well-known/oauth-protected-resource`, has an `authorization_servers` field that points at the authorization server.
* The authorization server's host is reachable from Anthropic's egress range, the published IP addresses Anthropic's requests come from.
* That host answers `/.well-known/openid-configuration` or `/.well-known/oauth-authorization-server`.

In her case, opening only `mcp.shop.example` to Anthropic's range would leave the job half done, because `login.shop.example` has to be reachable from it as well.